Which of three places supplied the listening address for a ferry operator's timetable agent? The developer checked the YAML settings file, then the container's environment variables, then guessed at the built-in default, and still isn't sure what the running process picked up.

A self-hosted Claude Managed Agents server answers this question in its startup log. When it starts, it logs the settings that you set, along with most defaults, and tags each value with its origin. A line for the address looks like this:

```
server.addr=0.0.0.0:8400 (file)
```

The `(file)` tag shows that the settings file provided the value. The developer reads the lines logged at startup and looks for the key in question. Two limits apply. Most defaults are listed, but not all of them. And a secret's value can't be checked this way, because the server logs `***` in its place.